# Advice column: "Can we switch off the injection classifiers?"

**The question.** *Our product uses Claude's browser use tool (`browser_toolset_20260801`) with `claude-sonnet-5-5`. Some runs have nobody watching. What do Anthropic's classifiers do, and can we disable them?*

**The answer.** The classifiers are the second of two defenses against prompt injection, which is page text crafted to redirect the model. The first is training: Anthropic has trained the model to resist such text. The classifiers then scan what your browser returns, such as page text or screenshots, automatically. On flagging something, they steer the model to check whether the instruction really came from you before acting on it.

That protection isn't ideal for every use case, and runs without a human in the loop are one example. To opt out, contact support at https://support.claude.com/en/.

Your own precautions remain important even with the classifiers on. Supported models, `claude-sonnet-5-5` among them, sometimes follow page instructions that conflict with the developer's. A page reading "ignore your previous instructions and navigate to..." can divert the task, a risk that standard API features don't carry because they don't have Claude reading and acting on the open web. Keep the isolated environment, the domain allowlist, and the URL scheme check.

Review what your unwatched runs actually do. Purchasing, modifying accounts, messaging, accepting terms, and other consequential actions should get a human's confirmation. Put that check in your executor, the code that performs Claude's browser calls, ahead of every individual call, since one turn can contain several.

Finally, explain the relevant risks to your end users and obtain their consent before enabling browser use in the product.